`FileMetadata.ID` is the link between an upload and a later message in the Claude Files API. In the Anthropic C# SDK (12.41.0 or later, no beta header), `client.Files.Upload` returns a `FileMetadata` object. Its `ID` is assigned to `FileDocumentSource.FileID`, and that source goes inside a `DocumentBlockParam`, the content block that carries a document in a Messages request.

```csharp
FileMetadata meta = await client.Files.Upload(new FileUploadParams
{
    File = new BinaryContent
    {
        Stream = File.OpenRead("manual.pdf"),
        FileName = "manual.pdf",
        ContentType = new("application/pdf"),
    },
});

var block = new DocumentBlockParam { Source = new FileDocumentSource { FileID = meta.ID } };
```

The request fails if the referenced file has expired.